**Questions and answers on the Otter.ai listing for Claude**

*What is listed, and where?*
The Claude marketplace has an entry named Otter.ai, which presents Otter's MCP Server. The entry's tagline reads "Unlock your meeting intelligence".

*What does the server connect to?*
It integrates with the meeting intelligence platform of Otter.ai. Through that integration, users are able to run searches over meeting transcripts, pull up conversation records and draw insights from them.

*Who is it meant to help, and with what?*
The listing speaks of teams and names two uses. One looks backward, which is reviewing past discussions. The other looks forward, which is preparing for meetings. The listing claims that the server helps with both without the team leaving Claude.

*How many tools does it offer?*
There are three:

- `get_user_info`
- `search`
- `fetch`

*How can a particular meeting be located?*
A meeting can be found by its date, by the people who participated in it or by the topics it covered.

*Is the full transcript the only thing available?*
No. Besides full transcripts, Otter's MCP Server gives access to summaries and action items, so a team reviewing an earlier conversation has three kinds of content to draw on.